`cache_control` cannot be used to cache a thinking block directly in Claude prompt caching. Thinking blocks still have a route into the cache: when they appear in previous assistant turns, they can be cached together with the other content of the prompt. Cached that way, they count as input tokens whenever a request reads them from the cache.